Students using a homework tutor built on the Claude API complain about staring at a blank chat window. The developer likes the quality of the explanations and wants a shorter wait without weakening them. The fitting group of latency levers is request and display settings: prompt caching, streaming and thinking display.

These three aim to shorten the wait, or the part of it that anyone sees, without changing what the model can do. With prompt caching, a cache read skips reprocessing the prompt's prefix, so time to first token drops on every call that reads it. That saving can be too small to measure on a short prompt. Unless requirements or a latency profile say otherwise, this group is tested before other latency changes. The developer should time each setting and run it through the tutor's eval, since these levers are not exempt from checking.